The platform lead at a game studio is writing a rollout ticket for an internal level-design assistant and needs to break the safeguards work into steps. Her first draft says "switch it on, then adjust whatever looks wrong."

For Enterprise Frontier Safeguards (EFS), a beta feature, on Claude Models on Google Cloud (Anthropic managed), setup starts by opening the Claude Console from the Google Cloud console and has three parts:

1. Add cloud resources, meaning the storage bucket and encryption key.
2. Turn on EFS for a workspace.
3. Check the setup.

Her ticket needs a planning step ahead of these, since some choices can't be undone afterward. Planning covers which workspaces will use EFS, which cloud account and region will hold the Google Cloud Storage bucket, and which people on the team must take part.